List Skills is the Claude API endpoint that enumerates Agent Skills, the folders of instructions, scripts, and resources that extend Claude. Its results cover both origins: Anthropic Skills, which Anthropic pre-builds and maintains, and custom Skills, which developers upload and which are private to a workspace. The endpoint has a `source` parameter that filters the results by where the Skills come from.